A developer making a code migration bot wants control over which shell commands it may run. She has searched for a switch that enables approval rules, and suspects that she needs a particular model to get them.

Permission policies in Claude Managed Agents do this job. They control which agent toolset, MCP toolset and custom tool calls can run. There is no switch to find, since they are always on in the Managed Agents API. The status is the same whichever supported model she picks: beta on every model.

The required beta header is `managed-agents-2026-04-01`. Beta headers give access to features before they join the standard API. With that in place, she chooses a policy in the agent's `tools` configuration: `auto` lets the server allow, deny or ask, `always_ask` holds each call for approval, and `always_allow` runs calls without a check.